Whether to try again and when to try again are both things a Claude API response can tell the Anthropic Go SDK. For the timing, the SDK waits as long as the `retry-after` header says and otherwise uses a short exponential backoff. For the decision itself, on most methods such as `client.Messages.New()`, a header valued `true` or `false` takes precedence over the status code, and that header is `x-should-retry`. Its `true` value doesn't widen the narrower rules of some create methods, such as `client.Beta.Agents.New()`.